**Q: So the probability of success in a `/pre-meeting` doc is MoneyGuide's number and not something Claude simulated?**

That's right. The `/pre-meeting` skill in Anthropic's Claude for Financial Advisors plugin never computes or invents a plan probability, a funded status or a Monte Carlo result. MoneyGuide, the planning platform that the skill draws on, supplies its own net worth, probability of success and goals. Those values are quoted exactly as they came back and placed under Planning Opportunities as color. They never form a plan section of their own in the prep document.